Naomi, a freelance web designer, installed Claude Code on her Mac with Homebrew. Whenever a new version appears she sees an upgrade command, means to run it later, and forgets. She has started leaving herself sticky notes.

Setting `CLAUDE_CODE_PACKAGE_MANAGER_AUTO_UPDATE` to `1` lets Claude Code run the package manager's upgrade command in the background when a new version is available. Naomi adds the environment variable to `~/.claude/settings.json` so that it applies every time she runs `claude`:

```json
{
  "env": {
    "CLAUDE_CODE_PACKAGE_MANAGER_AUTO_UPDATE": "1"
  }
}
```

The variable applies to Homebrew and WinGet installations, so her partner's WinGet install on Windows can use it too. With any other package manager, Claude Code continues to show the upgrade command without running it, even when the variable is set.